Tomás is a first-year doctoral student starting the background reading for his thesis. He wants both published papers and early manuscripts that have been posted as preprints, and he asks which search sources Anthropic's Bio-Research plugin comes with.

The relevant category is Literature, written `~~literature` in the plugin's files; that placeholder stands for whichever literature tool the user connects. Three servers are included. PubMed searches biomedical literature and research articles. The bioRxiv server gives access to preprints from bioRxiv and medRxiv. Consensus offers AI-powered search and synthesis of peer-reviewed research.

The plugin's `CONNECTORS.md`, in the `anthropics/knowledge-work-plugins` repository, also names Google Scholar and Semantic Scholar, but as other options and not as included servers. They fit because any MCP server, the type of integration the plugin uses, works within its category.